**Two Claude API organizations: which one creates the profiles?**

Imagine a business with one Claude API organization for its own usage and another that serves its end customers, now adding Amazon Bedrock. For each customer to keep one ID on both platforms, all customer records should come from the customer-serving organization. The internal-usage organization is the wrong place, and so is a brand-new organization made for Bedrock. The same rule covers Microsoft Foundry and Claude Models on Google Cloud (Google managed). These per-customer records are user profiles.